**`RequestOptions` for a per-request timeout in the Anthropic Java SDK**

`RequestOptions`, imported from `com.anthropic.core.RequestOptions`, lets one Claude API call in the Anthropic Java SDK carry its own timeout. Build it with a `java.time.Duration` and pass it as the second argument, after the request parameters. In this example `client` is an `AnthropicClient` and `params` is a `MessageCreateParams`:

```java
import com.anthropic.core.RequestOptions;
import com.anthropic.models.messages.Message;
import java.time.Duration;

Message message = client
    .messages()
    .create(params, RequestOptions.builder()
        .timeout(Duration.ofSeconds(30))
        .build());
```

That request times out after 30 seconds.